During a demo at a semiconductor design house, the developer runs a script that tallies Claude Enterprise security results while an administrator refreshes the equivalent screen in a browser. The figures are one apart, and a minute later they agree.

No shared, stored result sits behind the two views. Each call to the Compliance API Security posture endpoint (`GET /v1/compliance/organizations/{organization_id}/security_posture`) evaluates every control again, and each load of the Security posture page does the same. Two causes can separate them: a setting changed between the request and the page load, or a setting failed to be read for one evaluation but not the other.

The script can make such gaps easier to explain by printing `evaluated_at`, the time at which the endpoint evaluated the controls, and by listing entries whose `status` is `not_evaluated`, which marks a setting that could not be read.